**Troubleshooting: code broke after a minor upgrade of the `Anthropic` NuGet package**

**Symptom.** A C# application that calls the Claude API through the Anthropic C# SDK stops compiling or behaves differently after a package update. Only the minor version number changed.

**Can a minor release do this?** Yes. The SDK follows SemVer (Semantic Versioning) conventions in general, but it allows some backward-incompatible changes to go out under a minor version number. Two causes are worth checking.

**Cause 1: the code relies on internals.** Find the types and members involved in the failure, and check whether they are documented for external use. Parts of the library that are public only in a technical sense, and were never intended or documented for outside callers, may change in a minor release. If the failure is in such a place, rewrite that code to use documented functionality. The C# API Reference lists every API method and parameter.

**Cause 2: the application is among the few affected.** A minor version can also carry a breaking change that was not expected to affect the vast majority of users in practice. In that case, adapt the affected code to the new release.

**What you can rule out.** All Claude API requests use an API version, and this SDK uses the one that was current at the release of its major version. A minor upgrade leaves the major number as it was, so the API version behind your requests has not moved.

**Where to look.** The SDK's repository is on GitHub at https://github.com/anthropics/anthropic-sdk-csharp, and the package page is https://www.nuget.org/packages/Anthropic.